**Q: I heard the screenshot-and-check step can be automated with Playwright, so I don't have to capture pages by hand. True?**

It is. According to Anthropic's article "Building agents with the Claude Agent SDK" (September 29, 2025), an MCP server like Playwright can automate an agent's visual feedback loop. MCP is the Model Context Protocol, which provides standardized integrations to external services. The visual feedback loop is the practice of handing screenshots or renders back to the model so it can check and refine its output.

The article lists three things such a server can do within the agent's workflow: take screenshots of rendered HTML, capture different viewport sizes, and even test interactive elements.